**`$.clock.every` for timed redraws in a Claude Code mod**

`$.clock.every` starts a repeating timer in a Claude Code mod, with the interval given in milliseconds. Paired with `$.ui.invalidate('ui.render')`, it redraws the mod's render sites (places such as a pane) on a schedule. Start it in the module's `session.start` hook:

```javascript
on('session.start', async ($, e, next) => {
  $.clock.every(1000, () => $.ui.invalidate('ui.render'))
  return next(e)
})
```

With `1000`, Claude Code runs the `ui.render` hook once a second, which keeps a clock, a countdown, or a value from outside the session current. A module that already has a `session.start` hook gets the line added to that hook.